**A coworker told me the KoalaFix plugin keeps some kind of shared team notes, and that you can see who verified each item. I assumed it was just a pile of notes with no attribution. Is my coworker right?**

Your coworker is right. The KoalaFix plugin in the Claude marketplace includes a skill called `koalafix`, which its listing describes as the team's shared memory in KoalaFix. That memory holds four kinds of things: facts, decisions, conventions and who is working on what. Each item comes with who checked it and when, so an entry about a team convention, for example, carries both the name of whoever checked it and the time of that check.